**Common misreadings of `anthropic_beta_deployments`, compared with actual behavior**

The Anthropic Terraform provider's `anthropic_beta_deployments` data source lists Claude Managed Agents deployments. Five of its fields are easy to read wrongly.

| Assumption | Actual behavior |
|---|---|
| Setting `max_items` to 0 returns nothing. | A value of 0 fetches all items, exactly as leaving the argument unset does. Otherwise the number is the maximum to fetch. |
| The `betas` list replaces the default `anthropic-beta` header values. | The list is additive. `managed-agents-2026-04-01` is always sent, the provider's `betas` are sent too, and the strings in `betas` are added to them. |
| An archived deployment has its own status value. | The computed `status` is only `active` or `paused`. An archived deployment shows `active`, and a non-null `archived_at` is what identifies it. |
| A budget `amount` of "50" means fifty dollars. | `budget.limit.max_list_cost.amount` uses minor units, so in USD "50" is fifty cents and "2500" is $25.00. |
| `async_tools` is a Boolean. | It is an attributes object with `enabled` and `disabled` variants. |

A few details complete the picture. The budget amount is an integer decimal string without leading zeros, and it is kept as a string so that no float rounding is ever applied. The `async_tools` setting says whether the agent can go on working and answer messages while tool calls are running, and it applies to each session created from the deployment. The `paused_reason` attribute tracks `status` strictly: it has a value when the deployment is `paused` and is null in every other case.